**Confirming what Claude can read**

A person who is handing over continuing work can verify Claude's access by asking `what can you access from here?` once the sources are in place. Those sources are the docs where decisions are recorded, the channels where work takes place, and the tracker. Connecting them and asking this question together form the second step of setting up an ongoing job in Claude Tag, after the work has been given a channel.